# Worked Example: Situating One Chunk of a Research Report

A developer is indexing an annual research review for retrieval-augmented generation (RAG). The report has been split into chunks, and one chunk describes software engineering work on Project Phoenix. She applies contextual retrieval, the technique from Claude Academy's "Claude with Amazon Bedrock" course in which Claude writes context for each chunk before it is stored.

**The prompt.** The report replaces `{source_text}` inside the `<document>` tags, and the chunk replaces `{text_chunk}` inside the `<chunk>` tags:

```text
Write a short and succinct snippet of text to situate this chunk within the 
overall source document for the purposes of improving search retrieval of the chunk.

Here is the original source document:
<document>
{source_text}
</document>

Here is the chunk we want to situate within the whole document:
<chunk>
{text_chunk}
</chunk>

Answer only with the succinct context and nothing else.
```

**A possible snippet.** "Section 2 of an Annual Interdisciplinary Research Review, detailing software engineering efforts to resolve stability issues in Project Phoenix. It follows the Methodology section and precedes Financial Analysis, forming part of a comprehensive report that covers ten research domains across the organization."

**What the snippet records.** It names the section that the chunk belongs to, identifies the neighboring sections (Methodology before, Financial Analysis after), and states what the overall report covers. For a chunk citing an incident ID, a snippet might also note that the same ID is mentioned in another section, such as Cybersecurity Analysis.

**Effect on retrieval.** The retrieval system now has more than the chunk's contents. It also has the chunk's position in the document structure and its relationships to other sections.

**Limits.** A simple document might show no dramatic improvement from this step. The value of contextual retrieval rises as documents become more complex, with intricate cross-references and dependencies between sections.